`/autocompact auto` is the Claude Code command that undoes a custom auto-compact window, meaning the point at which a conversation gets compacted.

```text
/autocompact auto
```

After it runs, the current model goes back to the window tuned for it. The same command also serves cloud sessions: it clears the size that was saved to the claude.ai account for the current model.